An engineer writing a timeline viewer for a warehouse-routing agent needs an identifier for every event. She has started a long chain of type checks, unwrapping agent messages, tool uses and status changes one by one just to reach each ID.

That chain is unnecessary. Events from a Claude Managed Agents session come in many variants in the Anthropic Java SDK (beta sessions API), and the `id` field that they share is read from the raw JSON value returned by `_json()`:

```java
import com.anthropic.core.JsonValue;
import java.util.Map;
import java.util.Optional;

Optional<Map<String, JsonValue>> obj = event._json().orElseThrow().asObject();
String id = obj.orElseThrow().get("id").asStringOrThrow();
```

Here `asObject()` yields an optional map of fields, and `asStringOrThrow()` turns the `id` entry into a string. The same lines work on events listed from history and on events arriving from the live stream, so one helper serves both.